**I use a custom `CLAUDE_CONFIG_DIR`, and Claude Code appears to ignore the profile I made with `ant auth login`. I thought they shared credentials?**

Normally they do. Claude Code and the Claude Agent SDK honor the same profile resolution as Anthropic's `ant` CLI, where a profile is the saved settings and tokens that `ant auth login` creates. Your setup may be hitting the one exception, which needs two conditions together: `CLAUDE_CONFIG_DIR` is set, and that directory has a profile of its own. Such a profile is named `claude-code-` followed by eight characters, so check your directory for that pattern. Setting the variable is not enough to trigger the exception; if the directory has no such profile, the shared resolution still applies.